**Q: We're switching Claude Desktop on 3P from Google Cloud's Agent Platform (formerly Vertex AI) to Claude Models on Google Cloud (Anthropic managed). The keys look the same, so can I just flip the provider in the old file?**

Write a new configuration instead. It's true that names overlap: the three `inferenceVertex` keys this provider uses, `inferenceVertexOAuthClientId`, `inferenceVertexOAuthClientSecret` and `inferenceVertexCredentialsFile`, are also key names on Agent Platform. Even so, when you move over, start a fresh configuration with `inferenceProvider` set to `anthropicGoogleCloud`, and use Claude API model IDs in it, such as `claude-sonnet-5-5`.